A deal lead has three lawyers ready to verify the same diligence grid at once, and the target's documents were exported from the data room into Google Drive. She asks which output format suits that arrangement.

The tabular-review skill in the corporate-legal plugin of Anthropic's claude-for-legal repository names two advantages of Google Sheets here. When the reviewed documents are in Drive, which its spec calls common for VDR (virtual data room) exports and internal repositories, each row's document name should be a hyperlink to the file. Sheets supports this click-to-source pattern natively, an advantage over Excel. Second, Sheets handles concurrent review better than a local `.xlsx` file, so the spec calls it the format to use when a deal team wants to divide the verification work. Her lawyers can each take rows and open the underlying document with one click.